Users of a spreadsheet formula helper like watching explanations type themselves out, so its Python developer does not want to give up streaming just to learn why prompt caching fails on follow-ups. No such trade is needed, because cache diagnostics on the Claude API works with the SDK's stream method. In this code, `r1` is the previous response, whose request also included `diagnostics`, and `messages` holds the conversation so far:

```python
with client.beta.messages.stream(
    model="claude-opus-5-6",
    max_tokens=1024,
    cache_control={"type": "ephemeral"},
    system=SYSTEM,
    messages=messages,
    diagnostics={"previous_message_id": r1.id},
) as stream:
    for text in stream.text_stream:
        print(text, end="", flush=True)
    r2 = stream.get_final_message()

diagnostics = r2.diagnostics
```

After the text is consumed, `stream.get_final_message()` supplies `r2`, which is checked just like a non-streaming response. A `diagnostics` value of `None` means no divergence was detected, a `cache_miss_reason` of `None` means the comparison is pending, and otherwise `diagnostics.cache_miss_reason.type` gives the reason.